**Who brings Claude's app into Slack, and where it can be deployed**

An organization can roll Claude's app out across all of Slack org-wide or limit it to chosen workspaces, and a Slack admin makes that choice as the last step of installation. Before that point, the admin finds the Claude listing in the Slack App Marketplace, picks **Add to Slack**, and reviews and approves the app on the organization's behalf. This process installs the Claude app in Slack.